Taking a published Claude chat artifact out of public reach on a Free, Pro, Max, or Ultra plan has two lasting costs. All personal storage data and shared storage data that the legacy artifact used is deleted for good. The same artifact also can never be published a second time, and only a newly created artifact can be shared in its place. The button that revokes access with these effects is "Unpublish."